**Can I just overwrite whatever credential the Claude Tag API points me to when it returns `credential_already_exists`?**

Not blindly. The Claude Tag API (beta, for Claude Enterprise organizations) sends this code with status `409` when another credential in the Bundle has the same `allowed_hosts` and `path_prefixes`. That credential's ID is in `error.details.credential_id`.

What it is depends on how you got there. If you resent a request to add a credential, the existing one is usually what your first request added, and you have nothing left to do. In any other case, read the credential before you change it. It might hold someone else's secret, and you can't restore that secret after replacing it.